The usage fields of Claude API responses are where prompt-cache maintenance takes place. A developer should know what a healthy cache loop looks like in them, so that a departure is recognizable. A nonzero `cache_read_input_tokens` is one basic sign of health. When cache reads drop, the job is to hunt down the specific invalidator, the particular thing that broke the cache. These fields merit another look after every change to the app, not only at setup.